**30fps and the main thread in Zoom Video SDK Windows apps**

30fps is the rate at which video should be throttled in a Zoom Video SDK app on Windows, so that the UI does not lock up. A companion rule sends every UI update to the main thread, which WinForms code handles with `InvokeRequired` and WPF code with `Dispatcher`. Both rules come from the pre-deployment production checklist in the Zoom plugin's Video SDK Windows guide.